A department chair recruiting experts to review a two-arm trial's results has a strong candidate who once consulted for the sponsor, and he also needs to tell recruits how often they would meet. Example text in Section 10.1.6 of the FDA/NIH clinical protocol template, an asset of the clinical-trial-protocol skill in Anthropic's anthropics/healthcare repository, covers both points and can be customized.

In it, safety oversight is directed by a Data and Safety Monitoring Board (DSMB) composed of individuals with the appropriate expertise, filled in at `<list expertise>`. Members should be independent from the study conduct and free of conflict of interest, or measures should be in place to minimize perceived conflict of interest. The DSMB meets at least semiannually to assess safety and efficacy data on each arm of the study.